The outreach-composer skill is part of Anthropic's Small Business plugin, published in the anthropics/knowledge-work-plugins repository on GitHub. It writes prospect outreach and follow-up sequences meant to sound like the business owner wrote them, not like an AI did. The skill learns a voice profile from the owner's own sent mail, grounds each message in something specific about the prospect, and builds the follow-up sequence behind the first message. Every send is queued for the owner's approval, and each touch is logged to the CRM.